Prompts such as "Search Loki logs for errors in the auth service" or "List all active incidents and their current status" show how a Claude Code user can ask about Grafana in everyday language. Others of the same kind are "Create an alert rule for when error rate exceeds 5%", "Show me all dashboards related to API latency" and "Query Prometheus for the p99 request duration over the last hour". These examples come from the listing of the Grafana (self-hosted) plugin, which must first be installed and configured with a Grafana URL and a service account token.